**I figured an AI course would tell me to automate every repetitive chore in my business. Is that what "AI Fluency for small businesses" teaches?**

No. The Claude Academy course teaches you to make a decision: which repetitive business tasks are good candidates for AI automation, and which should stay human-led. It also shows you how to build a repeatable AI-augmented workflow using three kinds of description, called Product, Process, and Performance Descriptions. You plan for Diligence at every stage of that workflow. Description and Diligence are two of the four competencies in the course's 4D Framework, alongside Delegation and Discernment.